Testing things at his desk, a help-desk technician remotely logged his second computer out of Claude for Government and then looked over at it. The screen had not changed, and a reply that was already underway finished appearing. He concluded that the logout had failed.

It had worked. When a session is signed out from the **Sessions** tab in the Claude for Government web portal, the other browser or application is not sent a live message. It learns of the revocation the next time it tries to use that session, when it is refused and asks for a new sign-in. A request already in flight at the instant of revocation may finish, but nothing new can start. The technician can confirm this by trying another action on the second computer, which brings up the sign-in request.